# Questions about model discovery in Claude Desktop on 3P

Model discovery lets Claude Desktop on third-party (3P) read the list of models from your provider. It works only when the provider and the credential kind support it.

**What happens if `inferenceModels`, the configured model list, is left unset?**
At launch, Claude Desktop fills the picker from the provider's model list.

**Which model do users start on if no default model is set?**
On the Claude API, Claude Platform on AWS, and Claude Models on Google Cloud (Anthropic managed), they start on Claude Code's default model, which the picker puts at the top. Its identity comes from Anthropic's model catalog, or from the copy shipped with the app where the app doesn't fetch the catalog. On every other provider, the first discovered model is the default.

**Has that always held for those three providers?**
No. Before Claude Desktop 19.28495.1, a device that the Enterprise Admin Console managed took the first discovered model.

**Can discovery help build a fixed list?**
Yes, in Claude Desktop 20.10192.0 or later. Click **Test model discovery** in the in-app configuration window, then add the results from the **Choose a model** menu below the model list. Microsoft Foundry offers no such test, so deployments there that have their own names must be entered by name.

**With a picker filled from a gateway, how do new conversations get the 1M context window?**
Set `modelPrefer1mContext` to `true`, and it applies to every model that the gateway marks as supporting 1M. In a configured list, the key acts on each entry that sets `supports1m`. It matches the effect of `prefer1m: true` with `supports1m: true` on a single entry: the model appears once, and new conversations with it use the 1M window.